Sensitive data that already sits in Claude Enterprise chats and files can be located by scanning them through the Claude Compliance API. The integration described for that scan is Teleskope, which supports investigating the exposure and enforcing data security policies. When exposure detection should come with usage monitoring and audit-ready security insights, the matching integration is Strac, also built on the Compliance API. Each has its own setup guide, and a Claude Enterprise Primary Owner must enable the API before either one connects.